**`start_block_index` and `end_block_index`**

`start_block_index` and `end_block_index` are integers in a `search_result_location` citation from the Claude Messages API. They mark a range within the `content` array of text blocks in the cited `search_result` block. `start_block_index` is the 0-based position of the first cited block. `end_block_index` is exclusive and always greater than the start. A search result with one text block is cited as 0 to 1:

```json
{
  "type": "search_result_location",
  "cited_text": "Keys can be generated from the dashboard.",
  "source": "https://docs.company.com/api-reference",
  "title": "API Reference - Authentication",
  "search_result_index": 0,
  "start_block_index": 0,
  "end_block_index": 1
}
```